Fatima runs client services at a small agency. This morning Claude gave her two things in Slack: a recap of yesterday's channel discussion and a draft email to a client about a delayed delivery. She has ten minutes and is deciding how closely to read each.

The guidance for Claude Tag, which is Claude working in a Slack workspace, is to read Claude's work before using it, in proportion to what's at stake. A summary can be skimmed, so the recap needs only a quick pass. Something going to a customer or changing a system gets a careful read, so most of her ten minutes go to the email.

If a result needs checking, such as a delivery date in the draft, Fatima can ask Claude to show its work in the same thread. Claude reads her reply there without another mention.